**Claude Managed Agents session shows `rescheduling`. Is it dead?**

No. `rescheduling` is the status of a session that is (re)scheduling after a retryable error occurred. It is ready to be picked up by the orchestration system, and the next step in the lifecycle is `running`:

```
rescheduling -> running <-> idle -> terminated
```

The status that marks a session as permanently over is `terminated`, which is irreversible and occurs on completion or after an unrecoverable error. The contrast is in the kind of error: a retryable one leads to `rescheduling`, whereas an unrecoverable one ends the session. Errors themselves are reported as `session.error` events in the session's event stream.